**Is there a beta header or setting that unlocks fallback models for Claude Haiku 5.5?**

*Already sending `server-side-fallback-2026-07-01`. Still a 400:*

```text
'{model}' does not support the `fallbacks` parameter.
```

Your header isn't the problem here. This `invalid_request_error` from the Claude API appears when a request lists fallback models for a model that has none, and Claude Haiku 5.5 is such a model. Server-side fallback, the beta in which the API retries a refused request on another model, has nothing to fall back to in that case.

Take `fallbacks` out of the request, and handle a refusal by retrying in your own client. A missing beta gives a different message, `fallbacks: Extra inputs are not permitted`.